# From process start to first span: a timeline for Ruby programs calling the Claude API

Four things happen, in a fixed order, when a Ruby program traces its Claude API calls with OpenTelemetry and prints the result to the console. A *span* is one recorded operation, and a *tracer provider* is the OpenTelemetry object behind the spans a program creates.

**Moment 1: the libraries load.** `require "anthropic"` brings in the Anthropic SDK, and `require "opentelemetry/sdk"` brings in the OpenTelemetry SDK.

**Moment 2: the provider is registered.** The `OpenTelemetry::SDK.configure` block does this work. It has a deadline: it must run before the first Anthropic SDK call that should be traced. For console output, a `ConsoleSpanExporter` instance becomes the argument of `SimpleSpanProcessor.new`, and `config.add_span_processor` receives the processor. Both classes live under `OpenTelemetry::SDK::Trace::Export`.

**Moment 3: the client is built.** With the provider registered, a bare `Anthropic::Client.new` is enough.

```ruby
require "anthropic"
require "opentelemetry/sdk"

OpenTelemetry::SDK.configure do |config|
  config.add_span_processor(
    OpenTelemetry::SDK::Trace::Export::SimpleSpanProcessor.new(
      OpenTelemetry::SDK::Trace::Export::ConsoleSpanExporter.new
    )
  )
end

client = Anthropic::Client.new
```

**Moment 4: a call runs inside application code.** If the program opens a span of its own around the SDK call, the spans form a hierarchy. In the code below, `tracer` stands for the application's OpenTelemetry tracer.

```ruby
tracer.in_span("summarize_issues") do
  client.messages.create(
    model: "claude-opus-5-6",
    max_tokens: 1024,
    messages: [{role: "user", content: "Hello, Claude"}]
  )
end
```

That hierarchy is three levels deep. The `summarize_issues` span sits outermost, the SDK span lies within it, and the API span lies within the SDK span.